**Worked Example: Four Questions for the IHME GBD Connector**

The IHME GBD connector brings the Global Burden of Disease (GBD) study to Claude. Its marketplace listing says that this study, from the Institute for Health Metrics and Evaluation (IHME), is the largest and most comprehensive effort to quantify health loss across places and over time. The listing's four example questions each touch a different part of the data.

**"What are the top causes of death in Nigeria?"** This one concerns deaths, which the connector can query along with DALYs, YLLs and YLDs. Listed tools with "cause" in the name are `get_cause_burden` and `get_cause_trend`.

**"How has life expectancy in China changed over time?"** Life expectancy is available, as is healthy life expectancy (HALE). The tool list includes `get_life_expectancy`, `get_hale` and `get_le_decomposition`.

**"Which risk factors drive the most cardiovascular disease in Latin America?"** Here the relevant data is risk factor exposure and attributable burden, both of which the connector covers.

**"Compare child mortality across India's states."** Child mortality is another queryable measure, and `get_child_mortality_trend` and `get_multi_location_trend` both appear among the tools. Socio-demographic Index (SDI) context is offered for development comparisons.

The examples leave some data untouched. Population, fertility and detailed injury, impairment and pathogen data can also be queried. The remaining "get" tools on the listing are `get_population`, `get_fertility`, `get_injury_burden`, `get_impairment`, `get_etiology`, `get_mmr`, `get_mortality_probability`, `get_percent_change` and `get_actual_vs_expected`.